**Why plan-validate-execute works**

Plan-validate-execute is the Agent Skills pattern in which Claude writes a structured plan and a script validates it ahead of execution. Four properties explain its value:

- **Catches errors early:** validation finds problems before changes are applied.
- **Machine-verifiable:** scripts provide objective verification.
- **Reversible planning:** Claude can iterate on the plan without touching the originals.
- **Clear debugging:** error messages point to specific problems.